**I'm planning a trip and mostly care about what's near the hotel. My impression is that the Tripadvisor plugin for Claude is meant for that sort of question too, not just for finding a room. Have I got that right?**

Yes. The Tripadvisor plugin's listing in the Claude marketplace names four kinds of user query for which the plugin should be invoked: hotel research, comparison, rating checks, and gathering contextual data about a hotel's surroundings. For that last kind, it gives attractions and amenities as examples. A question about which attractions are close to a hotel therefore fits the plugin's stated use, as does asking how a hotel is rated or how two hotels compare. Nearby points of interest are among the data that the plugin can retrieve.